**Q: My Claude API error handling checks for HTTP 529, but I've switched to streaming. What signals overload there?**

Watch for an `overloaded_error` event in the stream. Per the evaluation set of the Claude Cookbook "Retrieval augmented generation" guide (July 2, 2024, written for Claude 3-era models), a streaming Claude API response may send this event during periods of high usage. It corresponds to HTTP status 529 in a non-streaming context. The condition is the same in both modes, but it is reported differently, so code that reads a stream should recognize `overloaded_error` among the events it receives as well as handling status 529 on non-streaming calls.